An event planner wants a spinning party popper for her agency's Slack. She suggests two shortcuts: type the little picture character from her keyboard into each frame, or grab a ready-made drawing from whatever art comes with the tool.

The slack-gif-creator skill, which Anthropic publishes in its anthropics/skills repository for making animated Slack GIFs, steers Claude away from both. It tells Claude not to use emoji fonts, and it gives the reason: they are unreliable across platforms. It also tells Claude not to assume that pre-packaged graphics exist in the skill.

The skill describes two other routes. The planner can upload an image, which is loaded with the PIL imaging library's `Image.open('file.png')` and used directly or as a reference. Or the popper can be drawn from scratch with PIL's ImageDraw shape calls: `draw.ellipse`, `draw.polygon`, `draw.line` and `draw.rectangle`.